**Worked example: adding an analyst on a Claude Team plan**

Dana manages a research group whose organization uses a Claude Team plan. Her role is Admin, one of the built-in roles alongside User, Owner and Primary Owner. A new analyst, Sam, is joining, and the organization needs another seat for him.

First comes the seat. Provisioning new seats is a permission that only the Primary Owner has on Team and Enterprise plans, so neither Dana nor an Owner can add one. Dana isn't sure who holds that role, so she opens Settings > Account, finds that it is Priya, and asks her to provision the seat.

Priya mentions that the payment card needs updating. Dana cannot help with this, since Admins and Users can neither view or pay invoices nor add or modify billing methods. Luis, an Owner, takes it on, because Owners share those billing permissions with the Primary Owner.

The invitation is Dana's to send. Admins, Owners and the Primary Owner can all invite new members. She mistypes Sam's address on the first try, cancels that invitation and sends another, as the same three roles can cancel invitations and remove members. Sam's teammates with the User role could not have done any of this.

Sam joins as a User. He can create and modify chats and use projects, which are abilities that all four built-in roles have.